**Q: How do I keep apt from upgrading Claude Desktop on Linux?**

Tell the `claude-desktop` package not to add Anthropic's apt repository. For a Claude Desktop on third-party (3P) fleet, put this line in `/etc/default/claude-desktop` before you install the package, creating the file if it doesn't exist:

```
CLAUDE_DESKTOP_ADD_REPO=false
```

If the device already has the package, add the same line and also delete these two files from `/etc/apt/sources.list.d/`, if they exist:

```
claude-desktop.list
claude-desktop-updates.sources
```

These steps keep Linux devices on the versions your organization distributes. They are needed because the `disableAutoUpdates` key doesn't affect `apt upgrade` or unattended upgrades.